**The five Anthropic-schema client tools and the division of work**

Memory, bash, text editor, computer use, and browser use are the Anthropic-schema client tools of the Claude API. The label has two halves. "Anthropic-schema" means that Anthropic publishes each tool's schema and trains Claude on it. "Client" means that the code runs in your application, which carries out every call Claude makes and sends the outcome back as a `tool_result` block.